The Research Desk workshop app for Claude Managed Agents is intentionally not aimed at serverless hosting. Its orchestrator, the component that answers the head agent's dispatch calls, is a long-lived in-process watcher. A long-lived deployment is run as a container instead:

```bash
docker build -t research-desk . && docker run --env-file .env -p 3100:3100 -v desk-data:/srv/research-desk/data research-desk
```